Managing rate limits and costs, routing a request to a suitable model and trimming a prompt to a target length all depend on knowing an input's size in advance. Claude Platform supplies that figure through token counting, which reports a message's input tokens before the request goes to Claude. The endpoint to call is `/v1/messages/count_tokens`, shown here through the Anthropic Python SDK:

```python
import anthropic

client = anthropic.Anthropic()

response = client.messages.count_tokens(
    model="claude-fable-5-2",
    messages=[{"role": "user", "content": "Please summarize this document."}],
)

print(response.json())
```

Treat the result as an estimate rather than an exact figure.